# Worked example: delivering a Managed Agents report to a Slack thread

A user writes "@databot what's driving Q1 revenue?" and attaches `sales.csv`. The Claude Cookbook's Slack data analyst bot (April 8, 2026; Anthropic Python SDK with beta methods, plus Bolt for Python) starts a Claude Managed Agents session and follows it in its `relay_stream` function. The first `agent.tool_use` event produces a single "Running analysis..." post. Each non-empty text block in an `agent.message` event replaces the value of `summary`. When `session.status_idle` arrives, the loop stops and this code runs:

```python
mrkdwn = SlackMarkdownConverter()  # from markdown_to_mrkdwn, created at setup

if summary:
    text = mrkdwn.convert(summary)
    if len(text) > 3900:
        text = text[:3900] + "\n_(truncated)_"
    app.client.chat_postMessage(channel=channel, thread_ts=thread_ts, text=text)
outputs = client.beta.files.list(scope_id=session_id, betas=["managed-agents-2026-04-01"])
for f in outputs.data:
    if not f.downloadable:
        continue
    content = client.beta.files.download(f.id).read()
    app.client.files_upload_v2(
        channel=channel, thread_ts=thread_ts, filename=f.filename, content=content
    )
```

**The summary.** `SlackMarkdownConverter`, from the `markdown-to-mrkdwn` package, converts the agent's Markdown first. Suppose the converted text is 4,500 characters long. Slack's text limit is roughly 4,000 characters, so the bot keeps the first 3,900 and adds `_(truncated)_` on a new line. A 1,200-character summary would be posted whole.

**The files.** Listing with `scope_id=session_id` and the beta flag `managed-agents-2026-04-01` returns everything in the session: the CSV the bot uploaded as well as `report.html` and any charts the agent produced. The `downloadable` check skips the CSV, so the user does not get their own data back.

**The upload.** For each remaining file, `client.beta.files.download(f.id).read()` fetches the content from Anthropic, and `files_upload_v2` attaches it to the same thread under the agent's filename.